Adaeze runs a shared services center where a single finance task may pass through three people and two automated steps. She would like less manual chasing, but she refuses to let her staff lose their say over what happens.

BlackLine, an agentic finance and accounting platform powered by Claude, claims to handle both needs. Its Claude Marketplace listing includes the capability "Orchestrate financial workflows," which it explains as coordinating AI agents, people and processes across complex financial operations. According to the listing, this reduces manual effort while keeping finance teams in control.

Three things are being coordinated in that description, and people are one of them alongside AI agents and processes. For Adaeze, the relevant point is that BlackLine pairs the reduction in manual work with continued control by the finance team in the same claim.